Plugin installation settings don't dependably block a plugin that's in a Claude Tag Bundle, which loads plugins into Claude's Slack sessions (Claude Tag API, beta, Claude Enterprise only). Marked `not_available` or limited to a group of members, it can keep loading. Stopping it means removing it from the lists your pipeline sends, from every Bundle that holds it, and from the other places where it's attached. A session already running might hold on to it even then.